A seller on a secondhand-book marketplace keeps listing titles that never ship. The developer plans a "ban" button whose only action is to sever the seller's Claude account from the site.

That button would not ban anyone. With signing in with Claude, severing means unlinking the sign-in connection, the lasting link between the app and a user's Claude account. Unlinking ends the refresh token at once, but it doesn't block the user, who remains free to sign in again. It also leaves `sub`, the user identifier in the ID token claims, unchanged.

The unchanged `sub` is what makes a real ban possible. The marketplace records the seller's `sub` in its own block list and rejects any sign-in whose ID token carries that value. Signing in with Claude is a Beta Service, so its behavior can change, and it might not be suitable for production use.